A page that loads the Zoom Video SDK's CDN build, with no bundler involved, will not find an export called `ZoomVideo`. To get an object on which `createClient()` can be called, the code has to take the `.default` property of a differently named global:

```javascript
// CDN exports as WebVideoSDK, NOT ZoomVideo
const ZoomVideo = WebVideoSDK.default;
```

That global is `WebVideoSDK`, as the partner-built Zoom plugin's `build-zoom-video-sdk-app` skill in Anthropic's knowledge-work-plugins repository explains.